# Security Briefing: MCPB Servers Run Without a Sandbox

**Subject.** MCPB is the format for distributing a local MCP (Model Context Protocol) server together with its runtime. This briefing summarizes the security guidance in `build-mcpb`, a skill in the mcp-server-dev plugin of the anthropics/claude-plugins-official repository.

**What the platform enforces.** MCPB enforces no permissions. Mobile app stores do, but MCPB has no sandbox, and its `manifest.json` has no `permissions` block. Once launched, the server process holds the user's full privileges.

**What the developer must build.** A developer who expects to scope filesystem or network access through the manifest will find that no such feature exists. The scoping has to be written into the tool handlers, the functions that carry out each tool call. The skill states two rules without exception: validate every path, and allowlist every process spawn. Its reason is that "nothing stops you at the platform level."

**When the risk is not worth taking.** A server that does nothing except call a cloud API should not be an MCPB at all, according to the skill, which describes such a server as "a remote server wearing an MCPB costume." Running it locally gives the user nothing, while the developer accepts the burden of local security for no reason. A remote HTTP server is almost certainly the better fit in that case.

**Required reading.** Two reference files accompany the skill:

- `references/local-security.md` deals with path traversal, sandboxing and least privilege. The skill calls it "mandatory reading, not optional."
- `references/manifest-schema.md` is the complete field reference for `manifest.json`.